**Q: I run a small support team, and honestly I'm a bit nervous. I assumed Intercom's own line was that companies bring in its Fin bot and then cut their support staff. Isn't that what they say happens?**

No, Intercom's stated view is the opposite. Fergal Reid, VP of AI at Intercom, said in the Claude customer case study on the company: "When people deploy Fin, they don't do layoffs. Instead, the customer service team moves up the value chain, doing things they couldn't do before." Fin is Intercom's customer service AI agent, which runs on Claude. The statement is Reid's account of what companies do after deploying Fin: in his telling, the human team takes on work that it previously could not do.